Someone on a Claude Team plan who wants to check the amount of the monthly API credits, or the date they expire, should look in the Claude Console. Inside the linked Console organization, Settings > Billing lists all the credits with both details. There is no risk of that API usage appearing as a charge on the Claude plan, since usage is never billed to it.